A DevOps volunteer notices that routine administrative chores in an open source project often wait on a person, and she enjoys automating such chores away. She wants to offer that skill to the Model Context Protocol (MCP) project, but she can't tell which Discord channel to open.

The MCP Infrastructure working group matches her interest. Its focus is shared project infrastructure and automation that makes routine administration self-service. David Soria Parra, Den Delimarsky, and Sambhav Kothari are the leads. Her trouble finding a channel has a simple cause: the Infrastructure working group has no Discord channel listed yet, unlike most MCP working groups. The MCP community page "Working groups and interest groups" explains how to join a group.